**Decision guide: which HTTP status should a FHIR endpoint return?**

The `fhir-developer-skill`, part of the experimental Claude for Healthcare plugin in Anthropic's anthropics/healthcare repository, maps each outcome of a FHIR API request to one status code. These questions reproduce that mapping.

**Is something wrong with the token?** A token that is missing, expired, revoked or malformed gets `401 Unauthorized`; the skill cites RFC 6750 for this case. A token that is valid but carries insufficient scopes gets `403 Forbidden`.

**Is the request malformed?** Malformed JSON, or a wrong `resourceType`, gets `400 Bad Request`. Those are the two cases that the skill lists for 400.

**Is the resource absent?** When the resource doesn't exist, the answer is `404 Not Found`.

**Did an If-Match check fail?** A mismatch between the `If-Match` value and the ETag gets `412 Precondition Failed`. The skill's table marks this row "NOT 400!".

**Does the content break the rules?** Missing required fields, invalid enum values (values outside a field's value set, its list of allowed values) and business rule violations all get `422 Unprocessable Entity`.

**Did the request succeed?** The code then depends on the operation:

| Operation | Status |
|---|---|
| Read, update or search | `200 OK` |
| Create | `201 Created`, with a `Location` header |
| Delete | `204 No Content` |

An update and a create therefore succeed with different codes, and the `Location` header is called for on the create.